**Which audience does the self-hosted Claude Managed Agents console validate tokens against? Any one in the list?**

Only the first. On a self-hosted Claude Managed Agents server, the issuer entry from your single sign-on setup has an `audiences` list, and the console checks each token against the first entry of that list.

The console signs people in through the identity provider application that you registered for the terminal login, so that application's audience is the one that belongs at the top of `audiences`. If you have several audiences and the terminal-login application's is second or lower, move it up to first place.